**Q: How much does Claude cost? Is there one price for everybody?**

There isn't a single price. According to Anthropic's Claude product overview page, Claude plans are available for three kinds of use: personal, team and enterprise. The plans vary in both how much usage they offer and what they cost, so the amount you pay depends on the plan you pick. The overview page gives no price figures itself. It directs people to the Pricing page, which is where Anthropic says to go to choose the plan that's right for you.